**Review comments on four proposed Claude Code deny rules**

A teammate proposed these deny rules for a settings file and asked whether they affect prompt caching, which reuses the unchanged start (prefix) of each request:

```
WebFetch
Bash(*)
mcp__*
Bash(rm *)
```

**`WebFetch`.** A bare tool name blocks the whole tool. Claude can't call it from the next request on, whether the rule is written into a settings file or added with `/permissions`, even in the middle of a turn.

**`Bash(*)`.** This is equivalent to the bare name `Bash`, so it blocks the entire Bash tool. Check that this is intended.

**`mcp__*`.** A tool-name glob also matches in the tool-name position. This one blocks only MCP tools, while `"*"` is the broader glob.

**`Bash(rm *)`.** A scoped rule works differently. Claude Code checks it when Claude attempts a call, so the tools Claude sees stay the same and the prefix stays intact. All allow and ask rules behave this way too.

**Cache effect of the first three rules.** With tool search active, the default on supported models, the request's tool definitions don't change and the cached prefix survives. With tool search unavailable or disabled, Claude Code removes the definition from the next request, which invalidates the cache. Deleting the rule later invalidates it again.

**If the aim is to drop one plugin's MCP tools.** Disabling a plugin that provides MCP servers follows the cache rules for removing an MCP server: deferred tools leave the cache alone, and removing upfront-loaded tools on purpose invalidates it. Claude's LSP tool comes from a different kind of plugin, a code intelligence plugin, which supplies it when enabled.